The operations director at a regional utility is asked by her board whether a response process that takes several days from alarm to action is still good enough. Anthropic's post "Preparing your security program for AI-accelerated offense" says it is not. Its seventh recommendation is to shorten incident response time, and the reason it gives is that exploits can appear within hours of a patch, so response processes that take days are too slow. Elsewhere the post explains that AI models excel at reversing a published patch into a working exploit, which shrinks the window between the two. Among the ways it lists to cut response time are automated first-pass investigation of alerts, handing incident bookkeeping to models, rehearsing five simultaneous incidents, and setting up emergency change procedures in advance.